# Decision Guide: Which Zoom API Rate Limits Apply to an Account?

Zoom groups its REST API rate limits into three tiers: Free, Pro and Business+. The questions below follow the rate-limits reference in the Zoom plugin, a partner-built Claude plugin in Anthropic's knowledge-work-plugins repository.

**1. Is it a Video SDK account?** If so, the plan decides the tier.

| Video SDK plan | Limits used |
|---|---|
| Pay As You Go (deprecated) | Pro |
| Annual Prepay Monthly Usage | Pro |
| Any other plan | Business+ |

**2. Is it a Business, Education, Enterprise or Partner account?** All four fall under the Business+ tier.

**3. Do the limits you observe differ from the documented ones?** The reference's advice is to check the account type, because Free, Pro and Business+ have different figures.

**4. Is your app the only one on the account?** Limits are counted per account and not per app. Every user and every app draws on the same allowance, which means that one heavy app can impact the others. This sharing explains a 429 (Too Many Requests) response on your first request of the day: another app on the account has used the quota.

**5. Did a daily limit arrive sooner than expected?** Zoom sorts endpoints into categories, and two of them, Heavy and Resource-Intensive, share a quota. Calls in either category count against it.

**6. Does the account need more room?** Since the limits belong to the account, upgrading it increases them for everyone on it, across all of its users and apps.